An administrator who wants to know how much artifact creation happened across an organization on a particular day, split by the kind of content (for example `text/markdown` versus other MIME types), can get that from the Claude API's beta analytics endpoints. Each request covers a single UTC day. The endpoint for this job is Get Artifact Activity, reached with an HTTP GET to `/v1/organizations/analytics/artifacts` using a key that holds the `read:analytics` scope.